**I thought every `sha256:` reference in a remote transcript's tool input had its text attached to the result. My validator flags orphans as API bugs. Wrong?**

Orphans are legitimate. In some Claude Enterprise organizations, Claude sends long connector text through a file. The Compliance API transcript then shows `sha256:<hash>:<path>` in the `tool_use` block's `input`, and the result ends with one entry per reference: the line `[Text from file sha256:<hash>:<path>]`, followed by the text.

An entry can be missing, for example when:

- the call was denied;
- the user stopped Claude while it was running;
- the text was edited before it was sent;
- the session ran on a self-hosted runner pool.

File uploads and attachments use the same kind of reference and get no entry at all.